# Decision Guide: Which Flow Calls for Which Zoom Contact Center Variable

Several environment variables for Zoom Contact Center are tied to a particular kind of flow. The contact-center skill in the Zoom plugin for Claude states the condition for each one, and the questions below follow those conditions.

**Does the app use the user OAuth flow?** If so, set `ZOOM_REDIRECT_URI` to the OAuth callback URL. Look for the value under Zoom Marketplace -> OAuth redirect/allow list.

**Does the integration have a web or chat entry flow?** Then `ZCC_CHAT_ENTRY_ID` applies, for Contact Center chat entry point routing.

**Is there a video engagement flow?** `ZCC_VIDEO_ENTRY_ID` provides Contact Center video entry point routing in that case.

**Is Virtual Agent involved?** `ZCC_ZVA_ENTRY_ID` covers virtual agent entry routing, and the skill marks it optional. This ID, like the chat and video IDs, comes from Contact Center Admin -> Flows -> Entry Points.

**Does the design include scheduled callbacks?** Scheduled callback flows use `ZCC_SCHEDULED_CALLBACK_API_KEY` for callback scheduling authorization. The key sits in the Contact Center campaign/flow callback configuration. The word "callback" appears twice in this guide with two variables attached: the OAuth callback URL belongs to `ZOOM_REDIRECT_URI`, while callback scheduling belongs to `ZCC_SCHEDULED_CALLBACK_API_KEY`.

More than one answer can be yes. The skill observes that Contact Center implementations often mix OAuth credentials with flow/campaign keys, and it adds this warning: "Keep OAuth secrets and campaign keys out of client-side source control."